Dmitri has to refactor one very long configuration parser, and every step depends on the step before it. He figures that throwing four Claude Code instances at the file at once would finish it sooner.

Claude Code's agent teams, an experimental and off-by-default feature in which a lead session directs independent teammates, are a poor match for this job. A team adds coordination overhead and uses significantly more tokens than a single session, and it works best when teammates can operate independently of one another. Dmitri's task offers no such independence.

For sequential tasks, edits to the same file, or work with many dependencies, a single Claude Code session or subagents are more effective. Subagents are helpers that work within one session and return results to the main agent. Dmitri's refactor is both sequential and confined to one file, so either of those choices serves him better.